**Retries and tools defined mid-conversation**

Retry logic can lead a client to send the same tool definition twice in one Claude conversation. If your code introduced `db_query` through a system message and then sends exactly that definition again, the repeat has no effect on the tools available. A client therefore doesn't have to suppress the duplicate. This holds for `tool_definition` objects in `tool_addition` blocks, a Messages API beta enabled by `inline-tools-2026-09-15` on supported models such as `claude-opus-5-6`.